Anyone receiving a filled-in pitch deck needs to know that it was checked in LibreOffice and not in Microsoft PowerPoint, since the two can display a file differently. To make that clear, each delivery is to carry this exact wording: "This file was validated using LibreOffice. Please review in Microsoft PowerPoint before distribution, as rendering differences may exist." Including it with every delivered file is a requirement placed on Claude by the pitch-deck skill in Anthropic's anthropics/financial-services repository.